**Q: `/source` in the private-equity plugin needs search criteria typed in up front or it won't run, correct?**

No, the criteria can be left off. In Anthropic's anthropics/financial-services repository, the private-equity plugin's `/source` command, which sources deals, takes a sector or criteria as its argument. Its argument hint shows the expected form:

```
argument-hint: "[sector or criteria, e.g. 'industrial services in Texas $10-50M']"
```

If criteria are provided, the command instructs Claude to use them. When none are given, Claude is told to ask the user for four things: sector, size, geography, and deal parameters. Typing `/source` alone is therefore meant to lead to those questions, while adding something like 'industrial services in Texas $10-50M' gives Claude criteria to work from.